A developer of a hotel concierge chat wants to load the property guide before guests start writing. He has been composing a realistic fake guest question for the priming call and worries about what Claude will say to it.

That effort is unnecessary with cache pre-warming in the Claude Messages API, where a request with `max_tokens: 0` writes the prompt cache without generating output. Its user message is only a placeholder. Any string with non-whitespace content works, so a word like `"warmup"` qualifies and a run of spaces does not. The model reads the placeholder but never answers it. The `cache_control` marker stays on the system prompt holding the property guide, and the Python SDK call passes:

```python
messages=[{"role": "user", "content": "warmup"}]
```